**Q: Reading through our Compliance API Activity Feed, I spotted `api_key_sensitive_actions_enabled`. What does it refer to?**

That update means the Claude Console setting **Allow API keys to perform sensitive actions** was changed. The Activity Feed records a change to it, whether on or off, as an `api_key_sensitive_actions_enabled` update in `claude_organization_settings_updated`.

The setting is the exception that lets API keys send Admin API requests that are normally reserved for access tokens, such as inviting someone or replacing the IP allowlist. While it's on, a person holding a leaked key can send them as well. Open the Security page at https://platform.claude.com/settings/security to see its current state, and turn it off if nothing needs it.